Live previews are an optional addition to a Claude Managed Agents event stream, built to remove the wait for assistant text. Without them, text is held until the model request that produced it finishes and is then sent as one buffered `agent.message` event. With them, a client can draw the text incrementally during generation. A connection has to opt in to receive previews. They do not replace anything: the buffered `agent.message` remains the authoritative record, so a client that skips the preview events still ends up with a complete and correct stream.